**Does Anthropic define a special error format for when I reject an agent's JWT at my token endpoint?**

Use ordinary OAuth errors. When a Claude Managed Agents workload authorization grant (the short-lived JWT that identifies an agent and its organization; beta, available by request) fails one of your verification checks, your authorization server answers with a standard OAuth error such as `invalid_grant` or `invalid_scope`. The checks cover the issuer, signature, type, audience, time, resource, your `aud_tenant` account identifier if you use one, caller policy, scope and replay. A token goes out only if all of them pass, so one failure is enough to return the error.